**Q: At some point I told Claude Code to "sacrifice grammar" for brevity, and I suspect rules like that are hurting its replies. Can anything find them for me, including in saved memories?**

Run this command in Claude Code:

```text
/doctor prompt-audit
```

Claude Code 2.1.354 (December 21, 2026) improved `/doctor prompt-audit` in two ways that fit your case. It checks saved memories, and it finds writing-style rules that make Claude's writing worse. "Sacrifice grammar" is an example of the kind of rule that it looks for. Both checks arrived in 2.1.354, so update first if `claude --version` shows an older release.